When an application halts a background tool call on the Claude Messages API, the history should say that the outcome is unknown. Anthropic's Python async tool loop tutorial writes this block for each call still running, starting with the package name from the `packages` map:

```python
{
    "type": "tool_result",
    "tool_use_id": tool_use_id,
    "content": f"{packages[tool_use_id]}: This tool call was stopped before it finished. Its outcome is unknown.",
    "status": "failed",
}
```

These blocks join the unsent final results gathered by `take_finished(0)`. The code next empties `running` and `packages`, calls `stop.set()` and `executor.shutdown(wait=False, cancel_futures=True)`, and hands any results to the history helper `add_results`. The function doing all of this is `end_running_calls()`.